`max_tokens` should be large when Claude Opus 5 or Claude Opus 4.8 runs at `xhigh` or `max`, the two highest levels of the Claude API's effort parameter. The larger limit gives the model room to think and to act across subagents and tool calls. A reasonable default is to start at 64k tokens and tune the value from there.